Out of curiosity, an ecologist clicked through every settings screen in the Claude Science desktop app looking for a switch about usage statistics, and found nothing. She hadn't missed it. The app has no in-app setting for telemetry, the product-usage data it sends to Anthropic.

That telemetry consists of event counts and timings. It doesn't include conversation content. Consent is covered by the organization's acceptance of Anthropic's commercial terms. Turning telemetry off is done at the device level, outside the app's own screens, with `disable_telemetry = true` at the top of config.toml or with the `DO_NOT_TRACK` environment variable.

This describes the standalone desktop app, which has closed. Claude Science is now in Claude; access to the app ended December 16, 2026 (January 8, 2027 for Enterprise).